The `Beta` prefix in `BetaAdvisorTool20260301Param` matches where the struct lives: the beta namespace of the Anthropic Go SDK. This param is the advisor tool, version `20260301`, one of the Anthropic-defined tools for the Claude API. Requests that include it are sent with `client.Beta.Messages.New` rather than with the non-beta `client.Messages.New`.

```go
advisor := &anthropic.BetaAdvisorTool20260301Param{}
```